The "on hold" counter in a 3D-print shop's model-checking dashboard has read 2 for a week, although both jobs are over. The code clears the hold only when a job resumes, and adds one when staff press stop.

Both rules misread Claude Managed Agents (beta). A dynamic workflow run, a job spread over many threads, that ends while paused gets `workflow_run.status_ended` with no `status_running` first, so the end also closes the pause. An interrupt sent during a budget pause ends no run and brings no second `workflow_run.status_idle`, because the runs are already paused. In Python:

```python
def track(paused, run_key, event_type):
    if event_type == "workflow_run.status_idle":
        paused.add(run_key)
    elif event_type in ("workflow_run.status_running",
                        "workflow_run.status_ended"):
        paused.discard(run_key)
```

The counter is the size of the set, and the stop button no longer touches it.